A contractor building a meeting bot for a tutoring company has the Zoom library starting up on Linux, and he has been handed the SDK credentials. His question is how the program proves who it is before it tries to enter a meeting.

The Meeting SDK Linux guide in the Zoom plugin (a partner-built plugin in Anthropic's knowledge-work-plugins repository) authenticates with a JWT token generated from the SDK credentials. The token goes into the `jwt_token` field of an `AuthContext`. The bot then creates the auth service and passes it the context:

```cpp
AuthContext auth_ctx;
auth_ctx.jwt_token = getJWTToken();  // Generate from SDK credentials
CreateAuthService(&auth_service);
auth_service->SDKAuth(auth_ctx);
```

In the guide's transcription bot pattern this is step 2, after `InitSDK` and before joining the meeting. The guide marks the JWT step as stable across SDK versions.